Someone reading the scores of a Claude eval needs to tell cases the model declined from cases it got wrong. For that reason a refusal is graded, not logged as an error, and is tracked under a separate metric that keeps refusal-zeros out of the capability-zero total. The same handling extends to one stop condition when the app fails to recover from it, and its partial output cannot pass: `schema_enforcement_failed`.